When several agent threads run inside one Claude Managed Agents session, their spend adds up toward a common limit, and an individual thread cannot be given a cap of its own. A thread's usage is priced by whichever model serves it, and each thread pauses separately from the others. The common limit in this multiagent setup is the one session budget set at creation.